**Exposing a database read or API call to an agent**

To let an agent use a database read, an API call or any other logic, put that logic in an async function that accepts a dictionary of arguments. Return the outcome as a dictionary whose `content` key holds a list with an item of type `text`:

```python
@tool("search_company_news", "Search recent news coverage about...", {"company": str, "topic": str})
async def search_company_news(args: dict) -> dict:
    # read a database or call an API here
    return {"content": [{"type": "text", "text": "..."}]}
```

The line above the function makes it a tool. This is the `@tool` pattern of the Claude Agent SDK for Python.